**Q: We use Claude Code through Bedrock, and I've started seeing codes that begin with `U+` in the text. What are they, and can I hide them?**

Those codes stand for invisible characters. Claude Code 2.1.361 (January 6, 2027) changed invisible characters to show as `U+` codes on Bedrock, Vertex AI, Foundry and gateways too, so a character that would otherwise display as nothing becomes visible.

To turn the display off, set the environment variable `CLAUDE_CODE_SHOW_HIDDEN_CHARACTERS` to `0`:

```bash
CLAUDE_CODE_SHOW_HIDDEN_CHARACTERS=0 claude
```

The same variable is the opt-out on Vertex AI, Foundry and gateways.